**Is the RAG evaluation hanging? The first progress bar flew by and the second one crawls.**

I'm running the baseline evaluation in the Claude Cookbook's "Retrieval augmented generation" guide (July 2, 2024).

**Answer:** That gap is normal. In the guide's recorded run, the retrieval evaluation covered all 100 questions in about 6 seconds. The end-to-end evaluation took about 5 seconds per question, and its progress bar estimated roughly 8 minutes for all 100. The second stage does more work, since it generates an answer for each question and then calls a Claude judge to grade it. Those timings came from Claude 3 Haiku generating and Claude 3.5 Sonnet judging.

A full run can also hit rate limits, depending on your usage tier. To conserve tokens, consider skipping the full end-to-end evaluation.